A finance director asked Claude to describe how it would model an acquisition target before doing any calculations. The outline is now on her screen, and she is tempted to reply "go ahead" without reading it closely, since the board pack is due soon.

Reading Claude's financial analysis plan before execution is where the value of requesting it lies. The review gives her four opportunities:

- Check the data sources Claude intends to use.
- Verify that the key assumptions are reasonable.
- Spot any missing components.
- Adjust the approach before time is invested in detailed calculations.

Suppose she notices the plan omits free cash flow. She can ask Claude to add it now with one message. A preliminary review like this often catches issues that would be costly to fix once the analysis is complete.